**Learning how large an artifact version is before fetching it**

The size of an artifact's content can be read from the Claude API without retrieving the text. The figure is numeric and counts the bytes in the UTF-8 encoding of the content. It is part of the metadata that the compliance endpoint `GET /v1/compliance/apps/artifacts/{artifact_version_id}` returns for an artifact version, under the field name `size_bytes`.